Code execution tool calls carry no charge of their own when the same Claude API request includes `web_search_20260209` or `web_fetch_20260209`. Later versions of either web tool qualify too, and one of the two is enough. The standard input and output token costs remain. Without one of these tool versions in the request, code execution is instead billed by execution time, tracked separately from tokens.